**LangChain Expression Language (LCEL) and the Claude XML agent**

LangChain Expression Language (LCEL) is what the Claude Cookbook's Python RAG agent tutorial (March 14, 2024, langchain 0.1.11) uses to initialize its `agent` object. The pipeline joins an input mapping, the prompt, the Claude LLM with stop sequences, and an output parser:

```python
from langchain.agents.output_parsers import XMLAgentOutputParser

def convert_intermediate_steps(intermediate_steps):
    log = ""
    for action, observation in intermediate_steps:
        log += (
            f"<tool>{action.tool}</tool><tool_input>{action.tool_input}"
            f"</tool_input><observation>{observation}</observation>"
        )
    return log

def convert_tools(tools):
    return "\n".join([f"{tool.name}: {tool.description}" for tool in tools])

agent = (
    {
        "input": lambda x: x["input"],
        "chat_history": lambda x: x["chat_history"],
        "agent_scratchpad": lambda x: convert_intermediate_steps(x["intermediate_steps"]),
    }
    | prompt.partial(tools=convert_tools(tools))
    | llm.bind(stop=["</tool_input>", "</final_answer>"])
    | XMLAgentOutputParser()
)
```

Here `prompt` is the XML agent prompt, `llm` is the `ChatAnthropic` model and `tools` is the tool list.